A customer who pushes back on price has not changed the part, so there is no reason to rebuild its model. The new figure comes from the operation record already stored for the job, re-derived by the `quote-build` skill, and the estimator releases it at Gate 4 as with any quote. That is how the rfq-to-quote skill of the Claude for Manufacturing plugin handles a price counter: its design step, step 7, stays closed and CAD is never opened again for it.